**Q: Before each new Messages API call, my app tidies up the old chat messages a little: it fixes typos and shortens some replies. The meaning is the same, so prompt caching should still hit, right?**

It won't, because the Messages API reads from the prompt cache only when the earlier messages match exactly. A message with the same meaning but different text counts as changed. Resend earlier messages exactly as you first sent them, and add the new messages after them.

A changed earlier message is one of the usual reasons that `cache_read_input_tokens`, the count in the response's `usage` field of tokens read from the cache, comes back lower than on the previous turn. Check that count after removing the cleanup step.